# Troubleshooting: a Claude Cowork scheduled task stalled, skipped something, or stopped

Scheduled tasks are prompts that Claude runs automatically on a cadence, on any paid plan. These symptoms have known causes.

**The run is waiting, or it finished without using a connector tool.** Check whether the tool is set to "Always ask," the setting that has Claude ask before using it. A scheduled task that calls on such a tool may wait for your answer or complete the work without it.

**The task cannot reach your Personal Finance accounts.** This is expected. Scheduled tasks share the capabilities of regular Cowork tasks (connected tools, skills, and installed plugins, for searching Slack, querying files, web research, and reports), but linked accounts in Personal Finance are excluded.

**Nothing ran while the laptop was asleep.** See whether a folder was picked during manual setup. Selecting one turns on **Require this computer**, which limits runs to times when the computer is awake and Claude Desktop is open. That option is offered only to organizations that have Computer access turned on.

**A task made in Dispatch no longer runs.** When Dispatch turns off for your account, scheduled tasks created there that remain on your computer stop. Those that already moved to the cloud continue. The move happens automatically for tasks created on your computer if you are on Pro, Max, or Ultra, or on a Team or Enterprise plan with Cowork in the cloud turned on. Click "Scheduled" in the left sidebar and check your tasks before setting one up again.